The IT lead at an architecture firm has rolled out Claude Desktop and wants staff to stop using the ready-made skills and workflows that come packaged with the app. So far he has relied on a reminder in the team chat, which new hires never see. A managed setting does the job instead.

Claude Desktop v1.15962.0, released on 2026-06-25, added `disableBundledSkills`, a boolean key that disables bundled skills and workflows. If he deploys by MDM, meaning a plist or registry policy pushed to devices, he sets `disableBundledSkills` to true. If he uses a local configuration file or bootstrap remote configuration, the key sits under `workspace` and keeps the same name:

```json
{
  "workspace": {
    "disableBundledSkills": true
  }
}
```

He should confirm that the machines run v1.15962.0 or newer, the first version with this key.